**Q: New to Claude Code subagents. If one of them hits an overloaded model, does it use my fallback list, and does that change the model in my main chat?**

It uses your list, and your main chat stays as it was. Claude Code applies the fallback model chain to subagents as well as to the main conversation. Take a session started this way:

```bash
claude --fallback-model sonnet,haiku
```

When a subagent's request fails over, Claude Code tries the configured fallback models in order, here `sonnet` and then `haiku`. The subagent continues on whichever model accepts the request. Your session's own model is unchanged by that switch. A chain saved in the `fallbackModel` setting works too, and the flag takes precedence when both are present.